A contractor is writing a small HTTP client by hand for a retail client, with no SDK involved. One function has to remove a storage entry from the client's Claude organization, and he is unsure which Anthropic-specific headers the request takes.

The call is Delete External Storage, a beta endpoint of the Claude API at `DELETE /v1/organizations/external_storage/{external_storage_id}`. Apart from authentication, it accepts two headers. The `anthropic-version` header is an optional string. The `anthropic-beta` header is an array of AnthropicBeta values. Anthropic's example requests, both for the Claude API and for Claude Platform on AWS, send these values:

```
anthropic-version: 2026-10-21
anthropic-beta: efs-2026-10-01
```

He can add both lines to his function's request. On the Claude API at `api.anthropic.com`, they go alongside `Authorization: Bearer $ANTHROPIC_API_KEY`.